**What is the web-artifacts-builder skill for, and when should Claude reach for it?**

The web-artifacts-builder skill, published in Anthropic's anthropics/skills GitHub repository, is a suite of tools for creating elaborate, multi-component claude.ai HTML artifacts. A skill is a folder of instructions, scripts and resources that Claude loads dynamically for specialized tasks, and this one works with modern frontend web technologies: React, Tailwind CSS and shadcn/ui. Its description limits it to complex artifacts, meaning ones that require state management, routing or shadcn/ui components. A simple single-file HTML or JSX artifact is explicitly outside its scope, so a request of that size is not a reason to use the skill.